A bakery owner with two shops spends every Monday morning copying figures out of three dashboards and still isn't sure what changed. She wants to explain the report once and stop rebuilding it by hand.

Anthropic's Small Business plugin, kept in the GitHub repository anthropics/knowledge-work-plugins, includes a skill called report-builder for this job. It takes a plain-English description of a recurring report and makes it repeatable. Claude defines the metrics, pulls them from whatever data sources are connected, and delivers a chat summary plus an XLSX workbook. It also saves the definition, so the same report reruns on demand or on a schedule. The skill states its aim this way: "The owner describes a report once. You build it, run it, and save the definition so it never has to be described again."